Cisco, London Stock Exchange Group and Slack are among the thousands of enterprises that, by the account of an Anthropic customer case study, rely on one data integration platform for machine learning applications, operational analytics and insights. The platform is Matillion, and its job is to help data teams build and manage the pipelines behind AI and analytics. Anthropic lists Matillion as a large, Europe-based company in the software industry.